Judging a cheaper agent configuration means reading its pass rate next to its price. The Claude Cookbook's "Cost Optimization on the Claude API" notebook puts both in one HTML table whose columns are config, trials (pass/n), mean pass, requests, $ / task, $ / 10k tasks and "vs baseline." Each configuration gets one row. The Python helper in the notebook that produces this comparison is `results_table`:

```python
def results_table(rows, *, numbered=False, ref="baseline"):
```